**Q: My Claude Code mod has a `Button` with children. Desktop shows what I expect, but VS Code shows different text. Bug?**

No, the two apps are meant to differ here. When a `Button` element in the tree your `ui.render` hook returns has a `children` prop, the Desktop app draws those children. The VS Code extension draws the button's `label` prop in their place.

Suppose the children read "Retry all" and `label` is `'Retry failed tests'`. A Desktop user sees "Retry all", while a VS Code user sees "Retry failed tests". If you leave `label` unset, it defaults to the text inside the children. Children other than a single string require Claude Code v2.1.295 or later.